Testing a Claude Code plugin consumes plan usage or adds to the API bill, because the model is called with your own credentials and the provider that your everyday sessions use. Three activities do this: the eval runs themselves, graders in which a judge model scores the result, and generating a suite with `claude plugin eval init`. A dollar amount such as `$0.61` in the output of `claude plugin eval` estimates those calls at list price.